**Q: Our team leans on an AI tool every day, and honestly I can't say whether it's a personal helper or something more. Is there a quick test?**

Claude Academy's course Building Effective Human-Agent Teams has an exercise for this called "Tool or teammate?" It judges whether an AI tool is a personal tool or closer to a teammate through three questions:

1. Does it act under its own name and sign-in, or under yours?
2. Does it remember your team's goals between conversations, or start fresh each time?
3. Can it read what your team writes in shared spaces, or only what you paste in?

The exercise supplies a prompt that has an AI ask these one at a time, waiting for each answer.